**Plan subagent (Claude Code 2.0.28)**

The Plan subagent is a subagent for plan mode that Claude Code, Anthropic's agentic coding tool, introduced in version 2.0.28. Two more subagent changes came with it. Claude could now choose to resume subagents, and it could dynamically choose the model that its subagents use.